Lena leads a small platform team. Her Python notebook uses one Claude model for everything, including the step that only invents short sample tasks for testing a prompt. She asks whether that step needs the same model as the rest.

Claude Academy's "Building with the Claude API" course treats the creation of test data for a prompt evaluation as a good opportunity to use a faster model like Haiku instead of the full Claude model. The recommendation names Haiku without a specific version, and it concerns generating the evaluation dataset, the list of inputs later fed into the prompt.

In the course's Python code, the `chat` helper takes the model from a variable through the entry `"model": model` in its request parameters. Lena sets `model` to a Haiku model before running the function that generates her test tasks.